# Troubleshooting OAuth connection records in the Claude Compliance API

An OAuth connection is the consent given to an OAuth app. The activity feed at `GET /v1/compliance/activities` reports connections with two types. `platform_oauth_connection_granted` is logged when a member of the organization approves an app's request to connect, which creates a new connection identified by the tagged ID in `oauth_connection_id`. `platform_oauth_connection_revoked` is logged when a connection is revoked, after which the app can get no new tokens through it.

## A connection ended, but the feed shows no revocation

Revocations are not all recorded. If the app revoked the connection, or the organization that registered the app did so, the event is recorded only in that organization, if it is recorded anywhere. A `platform_oauth_connection_granted` record with no matching revocation therefore does not prove that the connection is still active.

Before reaching any conclusion, confirm that the client paged until `has_more` was `false`, since a page can be shorter than `limit` while more activities remain.

## The `oauth_client_id` matches no app that this organization registered

On a grant record, `oauth_client_id` is the OAuth client ID of the app that received the connection. A tagged ID, which begins with `clid_`, may belong to an app that a different organization registered, so a failed lookup against local apps is an expected outcome.

## A validator rejects some `oauth_client_id` values

The field has two valid forms: the tagged `clid_…` ID and an untagged UUID. A check that demands the prefix drops legitimate records. This Python helper classifies the value and accepts both:

```python
def client_id_form(activity):
    value = activity["oauth_client_id"]
    return "tagged" if value.startswith("clid_") else "uuid"
```